**Q: I forgot to put $ARGUMENTS in my SKILL.md. So anything I type after the skill name just gets thrown away, right?**

No, the arguments are kept. `$ARGUMENTS` is the placeholder in a Claude Code skill that holds all the passed arguments as one string. When a skill's content does not contain that placeholder, the arguments are appended to the skill in this form:

```
ARGUMENTS: <value>
```

The skills reference in the claude-code-setup plugin states this rule. Take a deploy skill invoked as `/deploy staging`. If its SKILL.md includes `$ARGUMENTS`, the placeholder stands for "staging". If the placeholder is missing, the value is appended as `ARGUMENTS: staging`. The appended form applies only when `$ARGUMENTS` is absent from the skill.